`updated_at` is a date-time field on the Slack channel object in the beta Claude Tag API. It gives the time Claude Tag's record of the channel last changed. Every change to a setting moves it, but so can a change to something that no response holds. A later value is therefore a signal to read the channel again and is not proof that a setting changed. Attaching a Bundle to the channel or detaching one does not move the field by itself.